**Q: I keep seeing "memory-management" mentioned alongside Anthropic's productivity plugin. What is it, and where does it live?**

It is a skill inside the productivity plugin in Anthropic's GitHub repository anthropics/knowledge-work-plugins, defined in the file `productivity/skills/memory-management/SKILL.md`. The skill describes a two-tier memory system for decoding workplace shorthand, acronyms, nicknames and internal language, so that Claude understands requests the way a colleague would. One tier is a `CLAUDE.md` file used as working memory, and the other is a `memory/` directory that holds the full knowledge base. The productivity plugin is designed primarily for Cowork, Anthropic's agentic desktop application, and it also works in Claude Code.